Configure is a memory shared across AI assistants and offered to Claude users through the Configure Memory plugin in the Claude marketplace. According to its marketplace listing, it lets a user bring memories and preferences over from ChatGPT and other assistants. The result the listing claims is that Claude knows how the user likes to work from the first conversation.